**What replaces "no reasoning" in a Go service**

A bike-share operator tags incoming repair reports, such as flat tire or loose brake, with a Go service. On Claude Sonnet 5.5 it runs with thinking turned off, because the task is simple. The maintainer is preparing the switch to Claude Sonnet 5.6 and asks which configuration takes the place of the old one.

Claude Sonnet 5.6 uses adaptive thinking on every request, so the replacement is adaptive thinking at `low` effort. There are two ways to get adaptive thinking. One is to omit the field, which is named `Thinking` in the Go and C# SDKs and `thinking` elsewhere. The other is to send it explicitly:

```text
thinking: {"type": "adaptive"}
```

The effort level has to be set to `low` deliberately, since Claude Sonnet 5.6 defaults to `medium`. The code that reads responses also needs updating, because they can now start with `thinking` blocks.